**Compliance API: how do I list Artifacts, and whose do I get?**

Call the List Code Artifacts endpoint of Anthropic's Compliance API:

```
GET /v1/compliance/apps/code/artifacts
```

It lists the Artifacts owned by organizations under the parent organization. An Artifact is a page or site from a Claude product such as Claude Code, chat or Cowork, or a document made from one of Anthropic's built-in Artifact types, and the `artifact_type` field of the `ArtifactListResponse` object says which kind each one is. Downloading content and deleting an Artifact are handled by separate endpoints under the same path.